**Q: Conditional Access requires a managed device, and our gateway sign-in for Claude Desktop opens in the browser. Is there another sign-in route?**

There is, on Windows and macOS. For third-party (3P) deployments, Claude Desktop v1.25927.0 (2026-08-04) added two configuration keys that choose where identity-provider sign-in runs. `inferenceGatewayOidcAuthFlow` covers gateway credentials, and `inferenceVertexWorkforceAuthFlow` covers Vertex workforce-identity credentials. Each key selects either the system browser, which is the default, or the operating system's Microsoft account broker. Signing in through the broker lets the sign-in satisfy Conditional Access policies that require a managed device. If you leave the keys unset, users keep signing in through the system browser.